**When a polished answer feels too convincing**

For a history seminar, Tomás asks an AI about a trade route and gets back tidy paragraphs in an assured tone, complete with references. His habit so far has been simple: if it looks professional, he copies it into his notes. A classmate asks whether looking professional means being right, and he has no reply.

Claude Academy has an item aimed at this doubt, titled "Can you trust what AI tells you?" It starts from the experience Tomás just had, in which a question to an AI produces an answer that is confident, well-organized, and maybe even cited, and it addresses whether such an answer can be trusted. He can find it in "Learning the basics," the first part of Claude Academy's "How AI works" collection.